**Q: I've gone through the Code Review admin settings looking for the dropdown to pick a Claude model. I want more thorough PR reviews. Where is it?**

There is no such dropdown. Code Review, the GitHub pull request review feature for Claude Team and Enterprise plans, chooses the Claude models that reviews run on, and its admin settings offer no model choice.

The control you want is the review level, which sets how thorough each review is. The options are Quick, Standard (the default), and Deep. For more thorough reviews, an Owner or Claude Ship admin can select Deep, which takes the longest and costs the most. Quick moves in the other direction with a lighter, faster pass at the lowest cost.